T-1047, T-1048, T-1049 and T-1050 are the four open tickets in the customer-support breakout of Anthropic's agent-sdk-workshop repository, and each represents a different support archetype.

- T-1047 is a known issue with a documented workaround, so it should be resolvable.
- T-1048 is an Enterprise SSO (single sign-on) problem, probably a common misconfiguration, but the customer is a churn risk.
- T-1049 is a simple self-serve question that should take 30 seconds.
- T-1050 is an angry billing complaint that looks like a duplicate charge but might not be one.